In Anthropic's Claude for Manufacturing plugin, the export request specification is a written description of a scheduled data file, handed to a plant's IT team. The onboarding interview guide argues that it is frequently the fastest path to data in the whole build, on the grounds that IT is far more willing to schedule a report than to issue credentials. The same specification also serves to turn a file that someone dragged into the conversation by hand into one that arrives on a schedule.